Describing any feature or script, asking anything, sending their own prompts, writing instructions for their own agents, directing edits to any part of a requested document, and describing any scene are six things end customers can do in products built on Claude. In order, they match a coding assistant, a general-purpose assistant, a model gateway or resold API access, an agent or app builder, an open-ended drafting tool, and a video generator. Claude Platform, which classifies offerings as promptable or non-promptable, gives these six as its typical promptable offerings.